Dana looks after an open-source parsing library in her spare time. She wants something to inspect the repository on a regular timetable, never edit a file, remember what it said last time, and answer in a fixed format that her scripts can read. Her current habit of starting a fresh chat each week loses the thread between reviews.

The Claude Agent SDK suits this, and the Claude Cookbook recipe "Build a scheduled repository reviewer" (August 2026) shows the build. The review agent it produces is scheduled and read-only. It resumes its session instead of starting over, and it returns schema-validated verdicts, meaning results checked against a defined structure. Each verdict links the review to the previous one, which gives Dana a connected history in place of isolated reports.